To stop your client's variables from reaching the server, split the work across terminals while restoring a self-hosted Claude Managed Agents database on Docker Compose. Point the client at the server in a new, second terminal, and redo later changes there, such as archiving an agent again or revoking environment keys. The command that would hand those variables to the server is `docker compose`, so don't run it in the terminal that you set up for the client.